Claude Code's sec-default mod checks tools added by `user`-tier hooks (those of plugins a person installs) at `tool.list` for lookalike names. It drops a tool with no `mcp__` in its name that reads as an organization's tool with its words joined; the mod's README gives `McpCorpExport` as the example. It also drops one whose name differs only in case, or in how its words are joined, from a name the organization's tiers list. An `mcp__` name is never read that way, so the README's example `mcp__corp_tools__x` is not taken for a tool of `corp` by that comparison.